**Our launcher does a single sign-on exchange over the network each time it runs. How slow can it be before Claude Code has a problem?**

The budget is about three seconds to reach `exec`, and it applies every time the launcher runs. A Claude Code background session can run the launcher three times in series before its first output, so a slow step may be paid more than once.

For a script configured with `CLAUDE_CODE_PROCESS_WRAPPER` (v2.1.208 or later) or `processWrapper` (v2.1.210 or later), do slow work like the sign-on exchange lazily or serve it from a cache. Give any step that waits on the network a time limit of its own. Windows ignores the variable and runs processes unwrapped.